# Verifying a Claude Enterprise MCP tunnel on Docker Compose

An MCP tunnel in Claude Enterprise connects claude.ai to MCP servers in your network through a stack that you deploy, here on a Linux host with Docker Compose. The stack includes a proxy named `mcp-proxy`, and each MCP server appears in claude.ai as a custom connector. After an Owner adds the connector, a real tool call is the test that proves the tunnel's domain and certificate are correct.

1. Ask a member of your organization to open their connector settings in claude.ai and find the connector.
2. Have the member click **Connect** and sign in.
3. Have the member ask Claude to use one of the tools that the connector offers.
4. No more than 2 minutes after that call, run this command from the deployment directory:

```bash
docker compose logs --since 2m mcp-proxy | grep "request completed"
```

5. Among the matching lines, look for the one whose `request_host` field contains the connector's hostname. For a connector URL of `https://docs.abc123.tunnel.anthropic.com/mcp`, that hostname is `docs.abc123.tunnel.anthropic.com`.
6. Read the `status` field on that line. It holds the response that your MCP server gave.

A `status` of `200` or `202`, logged at the time the member made the request, shows that the tunnel works. Compare the time as well as the number, so that the line you accept belongs to the test call.

The 2-minute limit matches the `--since 2m` option, which restricts the output to recent log entries. Have the command ready before the member sends the prompt.